Files from an earlier Enterprise Frontier Safeguards (EFS, in beta) setup don't vanish when a Claude Platform organization retires its Amazon S3 bucket. A person with access to both the bucket and its key can still read whatever Transcripts, Safety Cases, and team responses remain. For that reason the bucket has to be emptied, down to earlier versions of files, ahead of any new use as customer-owned storage. The step that leaves the contents untouched is deleting the storage destination.